**Q: I'm new in-house and still learning the vocabulary. My understanding is that the holding letter option in Anthropic's demand triage skill just buys time and doesn't settle anything. Have I got that right?**

Yes. In the `/demand-received` skill of the litigation-legal plugin in claude-for-legal, the holding letter is Option B, and its stated tradeoff is that it resolves nothing but buys 2-4 weeks. The skill describes it as the fit when counsel needs time to investigate an inbound demand letter and does not want to concede anything or trigger the sender's deadline math. The next step is a short acknowledgment draft. By contrast, Options A (substantive response) and C (settlement response) both continue to `/demand-intake`.